**Q: Our logs have several temperatures (room, column, sample, electrophoresis) plus humidity. I figured the instrument-data-to-allotrope skill would put every temperature into one generic ASM field. Does it?**

No, the mapping depends on which temperature it is. The Field Classification Guide in the instrument-data-to-allotrope skill of Anthropic's bio-research plugin says that environmental conditions affecting measurement quality go in the Allotrope Simple Model (ASM) `device-control-document` or in technique-specific locations.

Ambient temperature maps to `ambient-temperature` (22.5°C in the guide's example), column temperature to `compartment-temperature` (30°C) and sample temperature to `sample-temperature` (4°C). Humidity maps to `ambient-relative-humidity` (45%). Electrophoresis temperature is the exception: the guide names no field for it and marks it as technique-specific, with 26.4°C as the example value.